Choosing a model for a real-estate listing tool, a developer notices two things in Anthropic's Global-MMLU results for Claude. Claude Fable 5.2 shows 99.5% in Italian while Claude Opus 5.6 shows 99.3%. Claude Opus 5.6 also shows 99.1% in German against 99.3% in Italian. She is tempted to rank the models and to treat German as weaker.

Neither conclusion follows. Global-MMLU extends the MMLU test set to 42 languages, and each score is a percentage of that same model's English score. The numbers serve to compare languages within one model and should not be used to rank models. Gaps smaller than about 1 percentage point also fall within measurement noise, which covers the German and Italian difference.

A gap worth noting is Claude Opus 5.6 at 97.2% in Yoruba against 99.6% in Spanish.